The `--debug-file` flag makes Claude Code write its debug log to a known path, and that log holds the execution details of hooks. Start Claude Code in one terminal:

```bash
claude --debug-file /tmp/claude.log
```

Then follow the log from another terminal:

```bash
tail -f /tmp/claude.log
```

A session that was started without the flag can still get a log: running `/debug` mid-session enables logging and gives a way to find the log path.